A solar-installation quoting agent on the Claude API (Claude Opus 5.5, Python SDK) passes its unit tests, yet last month a refactor began trimming old tool results and nobody noticed that Claude lost its earlier reasoning. The tests only send single requests.

Preserved thinking ties each `thinking` block's `signature` to the `system` prompt, `tools` and messages that preceded it, so the fault appears only when a conversation is replayed over several turns. The guard is a CI job: store one multi-turn capture for each traffic class (say, homeowner chats and installer chats) and replay each with `prefix_mismatch_behavior: "error"`, set explicitly under the header. A commit that newly edits already-sent content makes the request fail, and the build fails with it. CI is where `"error"` belongs; production must not use it while a measured cause of mismatches remains unfixed.